**Q: We're happy with our Standard and Premium seats on Claude Enterprise. I assume we're grandfathered in and can just renew on the same terms indefinitely?**

No, that assumption is mistaken. An organization on a seat-based Claude Enterprise plan with Standard and Premium seats will not be able to continue with that billing model past its next contract renewal. The plan is unchanged for now, so your seats and their per-seat usage limits keep working as they do today until you migrate, but the upcoming renewal is as far as the seat-based model goes. The current Enterprise model is usage-based: the seat fee covers access and usage is billed separately at standard API rates. To discuss migrating, reach out to your Anthropic Contact or the Sales team.